**What's the "effort" label beside the model name in Claude Enterprise, and should I just leave it as high as possible?**

That label is the effort level, and it appears next to the model name. Setting it higher gets you more thorough responses, but it also raises token consumption. Since Claude Enterprise usage is measured in tokens, leaving effort at the top for everything uses more than simpler work needs.

Match the level to the task at hand, and look at it when you check the model selector before starting. Your admin may also have set a default effort level or a per-model effort cap for your role.